Some desktop automation built on Claude runs with no human in the loop, and a protection that steers the model to check whether an instruction came from you may fit it poorly. Contacting Anthropic support (https://support.claude.com/en/) is how to opt out of that protection, the computer use tool's prompt injection classifiers. Leaving them enabled doesn't replace other safeguards: a dedicated low-privilege environment, restricted internet access, withholding sensitive data, and human confirmation of consequential steps remain important.